Staff at a furniture retailer keep the back-office assistant open for hours, and the engineer who maintains it wants to keep those conversations from growing too large. The company runs an older Claude model today and plans to try a 5.5 model next.

The anthropics/commerce-agents repository gives each kind of model its own setting for long sessions. On the Claude 5.5 models it is `clear_tool_results_above_tokens`, which turns on the API's server-side clearing of old tool results. On earlier models it is `compact_history_above_tokens`.

According to the repository's deployment guide, a stored conversation continues on either side, so existing sessions can carry over between model generations. One warning applies: when an earlier model compacted a conversation that then returns to a 5.5 model, start a new session or drop the stored `thinking` blocks, because the API can refuse them otherwise.